"Get started with Claude in Chrome," "Use Claude in Chrome safely," and the "Claude in Chrome permissions guide" are three Claude Help Center resources that Anthropic recommends Team and Enterprise admins share with users before those users begin with the Claude in Chrome browser extension. The first covers installation and core capabilities. The second describes risks and best practices. The third explains how users control what Claude can access.